**Why an MCP tool can't be run like a command**

Someone looking for a way to launch an MCP tool directly in the Claude app or Claude Code won't find one, because tools are handed to Claude rather than to the person. The way to get a tool used is to ask Claude. What the person does pick from menus are the server's resources, which are data to attach to a message, and its prompts, which are saved messages ready to send. Both apps learn about all three kinds by connecting to the MCP server and asking it to list what it has.